Fishing tournament entries give a catch's size either as a measured number or as a word like "undersized". The developer wrote that field with `oneOf`, added `not` to forbid an empty string, and received a 400 error from the Claude API.

Structured outputs, the feature that holds Claude's JSON to a JSON Schema, support neither keyword. Replace `oneOf` with `anyOf`, and drop `not`. Placement matters: `anyOf` returns a 400 error when it shares a schema object with keywords such as `type` or `properties`. Annotations such as `title` and `description` may sit beside it, while each `type` goes inside a branch:

```json
"size": {
  "title": "Catch size",
  "description": "Length in cm, or a word",
  "anyOf": [
    { "type": "number" },
    { "type": "string" }
  ]
}
```

Tools with `strict: true` follow the same rules as JSON outputs. On Claude 5.5 and earlier models, some rules and limits differ.